Suppose a teammate should save attestations on the Security posture page in claude.ai, but making that person an Owner of the organization is not wanted. The tool for this is a custom role, which can carry the ability to attest by itself. Seeing the page, attesting on it, and switching it off or on all follow from the member's role. If the organization does not have Security posture available, assigning a role opens nothing on that page.